**Consumer Key in the Claude Desktop Salesforce setup**

The Consumer Key belongs to the agent that a Salesforce admin registers for Claude Desktop in Salesforce's Headless Toolkit App. The admin copies it and later enters it as the OAuth **Client ID** of the Salesforce MCP server entry, which is the `clientId` field inside `oauth` in managed configuration. The consumer secret is not needed, because Claude Desktop is registered as an agent that runs on a local machine.